**Tracing a `tool_use` block named `bash` to its definition**

When a `tool_use` block in the beta Claude Messages API (`POST /v1/messages`) carries the name `bash`, the name alone does not reveal which bash tool version was declared. Two definitions share that fixed name, so the `type` value is what separates them. One is dated 20241022 and the other 20250124, which gives the identifiers `bash_20241022` and `bash_20250124`. A developer picks the version through `type` and leaves `name` set to `"bash"`, the string by which the model calls the tool.

```json
{"type": "bash_20241022", "name": "bash"}
```